**Where does US-only inference get configured for Claude Models on Google Cloud (Anthropic managed): on the client, in the URL, or per call?**

Per call. Include `inference_geo: "us"` on each request that should run inference in the US only.

The client's location setting looks like the natural place, and so does the `locations/global` segment of the base URL, but neither controls this. On Claude Models on Google Cloud (Anthropic managed), the location is separate from where inference runs. Leave it at `global`, which is the value the client uses when `ANTHROPIC_GOOGLE_CLOUD_LOCATION` is unset. A request for US-only inference therefore still goes to a URL containing `locations/global`, and `inference_geo` is what carries the choice.